A weather-app team sends its terminal coding assistant's traffic through an in-house proxy. The engineer who runs the proxy assumes the company's own key covers everything the tool sends, including its operational reporting.

One part falls outside the key. On Claude Enterprise, a customer-managed encryption key (CMEK) encrypts Claude Code on the CLI, message content included. But when Claude Code connects through an LLM gateway or proxy, meaning a custom `ANTHROPIC_BASE_URL`, CMEK doesn't apply to its operational telemetry.

The engineer can switch that telemetry off with the `DISABLE_TELEMETRY` environment variable set to `1`:

```bash
export DISABLE_TELEMETRY=1
```

Putting this line in the same setup script that points `ANTHROPIC_BASE_URL` at the proxy means that developers who use the script get both settings together.